**Is a checksum optional when I list an MCPB package in the MCP Registry? If not, how do I get one?**

It's required. The package metadata in `server.json` must include a `fileSha256` property holding the SHA-256 hash of the MCPB artifact, the file you host on a GitHub or GitLab release. Compute it with `openssl`:

```bash
openssl dgst -sha256 image-processor.mcpb
```

Put the resulting hash in the package entry next to `"registryType": "mcpb"`:

```json
"fileSha256": "fe333e598595000ae021bd27117db32ec69af6987f507ba7a63c90638ff633ce"
```

The MCP Registry, currently in preview, does not validate this hash, but MCP clients check it before installation.